**Procurement wants to know what an enterprise agreement for the Claude API can cover besides price, and whom to contact.**

For enterprise customers with specific needs, Anthropic's enterprise pricing can include four things:

- custom rate limits
- volume discounts, negotiated case by case
- dedicated support
- custom terms

So three of the four go beyond the per-token price. To open the discussion, send an email to sales@anthropic.com, or contact sales from inside the Claude Console at platform.claude.com/spending/rate-limits. The same sales team is the route for organizations that need rate limits above Scale, the highest of the standard usage tiers.